Warning and Note are two of the results that a finding can have in the Claude plugin directory's validation report, which the developer portal shows after you select **Validate**. With a Warning, the report shows the finding and you can submit without fixing it, although the plugin still has to follow the Anthropic Software Directory Policy. With a Note, the report gives information and nothing needs fixing.